The owner of a small furniture business wonders whether a ready-made plan for closing the monthly books means he can stop having his outside accountant look over the results. He has been reading the close-management skill in the finance plugin of Anthropic's knowledge-work-plugins repository, and its opening notice answers him: "This skill assists with close management workflows but does not provide financial advice. All close activities should be reviewed by qualified financial professionals."

The skill supplies a month-end checklist, task sequencing and dependencies, and status tracking, which is help with organizing the work. The notice applies to all close activities, with no exception for routine ones. So the owner can use the skill to plan the order of the month-end tasks, and he keeps his accountant as the qualified professional who reviews them.